**The CoinDesk Data & Indices Connector: An Overview**

In the Claude marketplace, the entry titled "CoinDesk" carries the tagline "Access Live & Historical Crypto Data, Indices". The product behind that entry is the CoinDesk Data & Indices Connector, which supplies market data on digital assets in two time frames: real-time and historical. Its listing says that institutional-grade infrastructure powers the data.

The listing describes broad coverage. It says users can reach regulated indices, benchmarks, spot prices, futures data and options data across leading exchanges. Within that coverage it singles out four kinds of detail: funding rates, open interest, orderbook depth and trade history. In general market usage, open interest is the number of derivative contracts still outstanding, a funding rate is a periodic payment between holders of opposite positions in certain futures contracts, and orderbook depth is the quantity of buy and sell orders waiting at different prices.

Three groups are named as the intended audience: traders, analysts and researchers. What they share, by the listing's account, is a need for comprehensive digital asset intelligence that spans markets and that they can obtain through natural language.

The connector exposes its data through tools, and the listing names 24 of them. They cover five areas: spot markets, indices, futures, options and news. Every tool name begins with `fetch_`, followed by the area it serves, as in `fetch_spot_tick` or `fetch_news`.